**External Keys (Claude API, beta organization endpoints)**

External Keys is a group of endpoints in the beta organization part of the Claude API reference. It manages external key configs for the caller's organization, and every path in the group begins with `/v1/organizations/external_keys`. The group has six operations: create, list, get, update, delete and validate.

```
POST   /v1/organizations/external_keys
GET    /v1/organizations/external_keys
GET    /v1/organizations/external_keys/{external_key_id}
POST   /v1/organizations/external_keys/{external_key_id}
DELETE /v1/organizations/external_keys/{external_key_id}
POST   /v1/organizations/external_keys/{external_key_id}/validate
```